**Two small annoyances from an older Claude Desktop build: I couldn't jump between search matches by keyboard, and I kept re-picking my model in Code. Were either of those addressed?**

Both were, in the same release. Claude Desktop v1.12603.1 (2026-06-11) added Find Next and Find Previous keyboard shortcuts to in-app search, so you can step forward and backward through matches from the keyboard. That was listed as a general change to the app. For Code, the release added model-picker memory: the model picker began remembering your last model choice, so you no longer had to select it again. Updating to v1.12603.1 or later gets you both changes.